**Automatic loading of a plugin's hooks file**

Claude Code picks up `hooks/hooks.json` on its own, with no declaration from the plugin's author. Declaring it anyway earns a warning when the Claude plugin directory checks the plugin's components, although the warning is not a block. The place where authors should leave that path out is the `hooks` field of `plugin.json`.